# Slash commands in Claude Code 2.1.319: questions and answers

Slash commands are typed into a Claude Code session and begin with `/`. These answers describe five of them as of version 2.1.319.

**Is there a command for speeding up Claude API code?**
Yes. The release added `/claude-api latency-optimize`, which finds where your Claude API code makes people wait and tries faster settings against your eval.

**Can `/usage` show how much I have spent if I have no spend limit?**
It can for developers behind a Claude apps gateway. Version 2.1.319 added spend for today, this week and this month for those who have no limit. The gateway must be running 2.1.319 or later.

**Does a `/loop` timer keep running in a cloud session?**
A timer stops with its container. Since 2.1.319, `/loop` confirmations in cloud sessions include a note saying so, and they offer a loop that survives.

**Where did the older models in `/model` go?**
The picker in 2.1.319 collects them under a "More models" row. Before this version they were listed after the current models.

**Why does the `/context` table have fewer rows?**
At the terminal, the table that Claude reads was made shorter. Each list is limited to its 10 largest rows, and MCP tools that load on demand are combined into one row per server until they're called.